The non-promptable classification widens who can get Enterprise Frontier Safeguards (EFS) on Claude Platform. An offering classified this way can serve every one of its end customers, the customers of the business offering EFS. Eligibility is demanded of just one group: end customers who store their own safety data and review their own Safety Cases. For a non-promptable offering on a cloud platform, including Claude Platform on AWS, ask your account team which requirements apply.